When one Claude Enterprise member sits in several groups that each have a shared monthly budget (a pool), the largest pool is the one used first. An admin may prefer a different sequence, for example spending a smaller project pool ahead of a bigger department pool. The place to define that custom order is Pooled budget priority.